**64, 1,000, 24 and 10: which number bounds what**

Sizing a large job for dynamic workflows in Claude Managed Agents (beta) raises four questions. How wide can one run go at a given moment? About that, the ceiling is 64 working threads, without a guarantee from the API. How many agents can it start in total? The answer is 1,000. How long can it last? It gets 24 hours unless the agent chooses another lifetime. How many can be open together in a session? By default, 10. These are the documented workflow run limits.